Matter planning and budget are what lpm-skills covers in the recommendation for firm litigators, where it is paired with the litigation-legal plugin. Matter intake and scope control are what it covers for in-house commercial lawyers in tech, whose recommendation pairs it with the commercial-legal plugin. Both pairings are starter packs, the initial skill recommendations made by the cold-start interview of the Legal Builder Hub plugin in the anthropics/claude-for-legal repository.